**Anthropic Human Review off, or EFS ZDR on: an effect on batches**

Turning off Anthropic Human Review, or operating under Enterprise Frontier Safeguards zero data retention (EFS ZDR, a beta arrangement), can stop one Claude API endpoint from accepting new work. For some organizations in either state, new batches are refused. The endpoint is `/v1/messages/batches`, the Batch API, which is marked "No" for ZDR of both kinds (Legacy and EFS) and "No" for HIPAA readiness.